**Code review: telemetry settings for a non-interactive Claude Code job**

The script under review runs Claude Code with `-p` and exports OpenTelemetry events so that the team can study denied tool calls through `claude_code.tool_decision`.

```bash
export CLAUDE_CODE_ENABLE_TELEMETRY=1
export OTEL_LOGS_EXPORTER=otlp
export OTEL_EXPORTER_OTLP_PROTOCOL=grpc
export OTEL_EXPORTER_OTLP_ENDPOINT=http://localhost:4317
export OTEL_LOGRECORD_ATTRIBUTE_COUNT_LIMIT=16
claude -p "run the test suite"
```

**Add `OTEL_LOG_TOOL_DETAILS=1`.** The rejected command lives in `tool_parameters`, a JSON string that matches the tool result event's shape except for post-execution fields like `git_commit_id`. For accepted calls, don't assume it equals the `tool_result` values, because a permission decision can rewrite the input with `updatedInput`.

**Reconsider the attribute limit.** Whenever the limit falls below an event's attribute count, the OpenTelemetry SDK first removes `parent_agent_id`, then `agent_id`, `request_id`, `permission_mode`, `classifier_category` and `classifier_verdict`, passing over any the event lacks. The last three drop in that order on v2.1.302 or later, and the first three require v2.1.310 or later. Several of these are the fields the team wants.

**Don't count denials by `classifier_verdict` alone.** The script passes no `--permission-prompt-tool`. If the job runs in auto mode and the classifier blocks repeatedly, nobody can answer the resulting prompt, so Claude Code denies the call. That event has `decision` `"reject"` and `source` `"config"` with no `classifier_verdict` at all.

**Group by `permission_mode` carefully.** Available from v2.1.301, it reports the mode active as the permission check started, one of `"default"`, `"plan"`, `"acceptEdits"`, `"bypassPermissions"`, `"dontAsk"` or `"auto"`. Manual mode is recorded as `"default"`, and subagent calls carry the subagent's mode, so one job can produce more than one value.